**Q: Size and charge ranges for the binder-gauntlet reference proteins?**

The back-tests page of binder-gauntlet, in Anthropic's `anthropics/life-sciences` repository, reports computed ranges for all 24 public references and for the 16 marketed or clinical ones among them. Several rows are identical for the two groups: length 58 to 363 residues, molecular weight 6.5 to 38.4 kDa, isoelectric point 4.04 to 9.24, fraction of charged residues (D, E, K, R) 0.13 to 0.34, and 0 to 9 liability motifs in total. Net charge at pH 7.4 differs at the negative end: −12.2 to 5.54 across all 24, and −9.59 to 5.54 across the 16. These values are calculated descriptors, not laboratory measurements.